Keep your own copy of everything the Claude Console hands you for building an Enterprise Frontier Safeguards (beta) bucket in Amazon S3, because it disappears from view after a passing test. What you need to save is the customer-owned storage setup file and its commands. A teammate who does the AWS work needs both from you, and you click **Test setup** only after that teammate is done. You reach the file by entering your bucket's details in the **Connect storage** dialog and stopping at the step named **Create in AWS**.